Cowork scheduled task sessions in the cloud take their owner from the task itself. When a user creates the task in Cowork, the Compliance API (Claude Enterprise only) reports each of those remote sessions as user-owned: `user` identifies the creator, while `agent_id` and `started_by_user` are both `null`. Passing that user's ID in `user_ids[]` on `GET /v1/compliance/apps/sessions/remote` matches these sessions.